`./agents/setup.sh` is the setup script for the road trip planner app in anthropics/claude-quickstarts, an example built on Claude Managed Agents. The app's two agents, its environment and its vault are defined in YAML under the `agents/` directory. They are created with this script and the `ant` CLI, which take over from the old cookbook version's `npm run setup`, a command that is now gone.

```
./agents/setup.sh
```